**I see `hipaa`, `inference_hooks`, and `fallbacks` among the possible `unsupported` values for message threads. What do they stand for?**

All three relate to your organization. They can appear in `error.details.unsupported` when the Claude API rejects a request with the 400 code `thread_unsupported_request`.

- `hipaa`: the organization has HIPAA readiness enabled.
- `inference_hooks`: the organization has Inference hooks turned on.
- `fallbacks`: the request sets `fallbacks`, and the organization can't use `fallbacks` with threads.

An organization in either of the first two states can't use message threads, which are in beta, so send the full conversation without `thread`. The third case depends on the request too: remove `fallbacks` to keep the thread, or keep `fallbacks` and drop `thread`.